A Zoom Team Chat bot that receives webhooks has to check each request and then route it by event type. Zoom's tutorial sample does the check first with `verifyZoomWebhookSignature(req)`, and only afterward takes `event` and `payload` out of `req.body`. A `switch` on `event` then picks the handler, including these two cases:

```javascript
case 'bot_notification':
  return handleBotNotification(payload, res);
case 'interactive_message_actions':
  return handleButtonClick(payload, res);
```

These steps form the function `handleZoomWebhook(req, res)` in chatbot-nodejs-quickstart, as presented in the partner-built Zoom plugin's `samples.md`.